The Claude Campus Ambassadors program, run by Anthropic, expects applicants to arrive with some level of AI fluency and some proficiency with Claude. Being an expert in all areas is not required, and Anthropic tells applicants, "We're here to help." The PhD Track has a more specific expectation: Anthropic is looking for scientists who are actively using Claude in their research.